Scrolling through autocomplete, the author of a welding-course Q&A bot hunts for the keyword argument that keeps a conversation on whichever backup model answered. She has created the object that remembers the handover and can't see where in the call to put it.

With client-side fallback (beta) in the Claude Python SDK, `BetaFallbackState` isn't a request argument. It is a context manager, so the call goes inside a `with` block. All three names are imported from `anthropic`:

```python
from anthropic import Anthropic, BetaFallbackState, BetaRefusalFallbackMiddleware

client = Anthropic(
    middleware=[BetaRefusalFallbackMiddleware([{"model": "claude-opus-4-8"}])],
)
state = BetaFallbackState()

with state:
    response = client.beta.messages.create(
        model="claude-opus-5-5",
        max_tokens=1024,
        messages=[{"role": "user", "content": "Which gas suits thin aluminum?"}],
    )
print("Served by", response.model)
```

She keeps one state object for each conversation and wraps every request of that conversation in it.